**Q: Why does ib-check-deck dump all the slide text into a file first?**

The file serves the number-checking script that comes with the skill. In `ib-check-deck`, a skill in the Pitch Agent plugin from Anthropic's anthropics/financial-services repository, Claude pulls text from every slide and writes it to a file so that script can process it. The skill's reasoning is that a deck with 30 slides is too much to hold in working memory reliably. While extracting, Claude also records which slide each line came from, because every finding needs slide-level attribution. The skill's illustration of such a finding is "$500M appears on slides 3 and 8, but slide 15 shows $485M".